**A colleague told me that if I switch off computer use for our Claude Enterprise organization, Claude may keep its access for a while. Is that true?**

Your colleague is right. On Claude Team and Enterprise plans, turning computer use off can take about an hour or longer, and until then Claude keeps the access it had. The same delay applies when an Owner or Primary Owner changes the App access lists, the lists that block or allow apps. For example, an app that you have just blocked may remain accessible to Claude until the change takes effect. Anthropic stated this in its November 20, 2026 announcement of the beta, in which Claude takes screenshots and works in member-approved apps.